A smart-home voice assistant sorts its list of device actions by how often each household uses them, so "dim lights" climbs above "lock door" partway through a chat. The developer suspects this shuffling is costing Claude its earlier reasoning and starts writing code to freeze the order.

That code is unnecessary on the Claude API. Preserved thinking lets earlier `thinking` blocks be sent back and reused, subject to a prefix check that confirms the conversation before each block is unchanged. For the `tools` array, the check compares a set keyed by tool name, not a sequence. Sending `lock_door` then `dim_lights` on one request and the reverse on the next gives the same set, so earlier thinking blocks stay valid. The allowance covers position only: the tools themselves must be unchanged, with the same name, description and `input_schema`.